**Q: I saw a screenshot of Claude Code with a custom bar at the bottom showing the model and the cost. Is that some kind of plugin?**

That bar is the Claude Code status line, and what sits behind it is a shell script that you configure. Claude Code passes JSON session data to the script on stdin and shows whatever the script prints at the bottom of the interface.

Because your script controls the output, the bar can show context usage, costs, git status, or anything else you want to track. It stays in view as you work, so you can read it at a glance. You can have Claude Code generate the script with the `/statusline` command, or write one yourself and add it to your settings.